**Q: Just checking I've understood: if the privilege-log-review skill can't tell whether a document is privileged, it leaves the privilege claim in place?**

That's right. In the privilege-log-review skill of Anthropic's claude-for-legal litigation-legal plugin, "uncertain" is the default state. Any entry that is neither confidently privileged (✅) nor confidently not privileged (❌) is marked ✅ + ⚠️, so it keeps its privilege designation and receives a flag for the attorney. The skill tells Claude not to withhold a designation on its own assessment of a subjective test, such as a communication's dominant purpose. Its stated reasoning is that under-marking waives privilege, a "one-way door", while over-marking is corrected by the attorney in review, a "two-way door", so the recoverable error is preferred.